**How to write an email address in self-hosted Managed Agents mail settings**

An address in the mail settings of a self-hosted Claude Managed Agents server takes the bare shape `local@domain`. A display name, meaning a person's or team's name placed alongside the address, doesn't belong in the value. If the server log for a risk detection email setup contains `must be one plain email address`, strip the value down to that bare shape and follow up with a server restart.